**Q: I'm on the `mid-conversation-tool-changes-2026-07-01` beta. Can I send `tool_addition` again to update a tool's description mid-conversation?**

No. Under that Claude API beta, `tool_addition` works by reference: it points at a tool, so it cannot say "the same tool, now with a different description". This matters on preserved-thinking models such as Claude Fable 5.2, where each thinking block's `signature` records the set of `tools`, and rewriting a definition already sent invalidates the later reasoning.

Connectors have the same gap. If a connector returns a different tool list when it reconnects, there is no natural append-only form for that change. Where the `inline-tools-2026-09-15` beta is available you can send the changed definition by value; otherwise freeze each tool's text for the conversation.